**`ant beta:worker` on Claude Models on Google Cloud (Anthropic managed)**

`ant beta:worker` is a command of the `ant` CLI, and it isn't supported on Claude Models on Google Cloud (Anthropic managed), the Anthropic-operated Claude API reached through a Google Cloud project. The CLI itself can be used with the platform, on version 1.43.0 or later, and Managed Agents works there through the SDK clients. Self-hosted workers on this platform are written by the developer.